**The accuracy case for pairwise comparison**

Pairwise comparison, in which a model judge sees two Claude app outputs for one input and chooses between them, tends to be more accurate than scoring each output separately and subtracting the scores when the quality criteria are fuzzy. The reason lies in what judges do well. They are better at answering "which of these two is better" than at placing a single output on an absolute scale. The advantage is a tendency tied to fuzzy criteria, not a guarantee for every eval.